**Could you show a minimal Python example that puts a job on my own sandbox? Also, does the order matter, worker first and then session?**

With the Python SDK on the Claude API, Claude Managed Agents (beta) needs one call to create the session on your self-hosted environment and another to send it a `user.message` event:

```python
client = anthropic.Anthropic()

session = client.beta.sessions.create(
    agent=agent_id,
    environment_id=environment_id,
)

client.beta.sessions.events.send(
    session.id,
    events=[
        {
            "type": "user.message",
            "content": [
                {"type": "text", "text": "List the files in your working directory."},
            ],
        },
    ],
)
```

As for order, a self-hosted environment behaves as a work queue, and the session waits there until a worker (the process on your host that runs tool calls) claims it. Creating a session while no worker is connected doesn't cause a failure. The session remains queued.